**What a C# museum-catalog service must still do itself**

An auction house's C# service writes lot descriptions with Claude. After turning on the Claude SDK's automatic resuming, the team plans to delete all of its own code for continuing paused work.

Some of that code has to stay. Automatic resuming for Resumable Messages (beta, header `resumption-2026-10-08`), where a paused turn continues from a token, leaves out three kinds of request:

- token counting
- the Message Batches API
- requests that set `thread` without the thread helper (the property is `Thread` in C# and Go)

The service's nightly batches fall in the second group, so a paused batch request is resumed by sending its token in a later batch. Its chat feature, which sets `Thread` directly, also keeps resuming by hand unless it adopts the thread helper.